**Our worker crashed, so a different process with a new session ID will resume the chat from our database. Do the saved thinking blocks survive that?**

They do, provided the content you send is the same. On Claude models with preserved thinking, such as Claude Opus 5.6, the prefix check compares `system`, `tools`, and the messages before each thinking block with what was there when the block was produced. It looks only at content. Sessions, IDs, and users play no part, so identical content passes in a brand-new request, and a forked copy of the conversation passes too. The risk in your setup is the reload: if rebuilding the saved chat alters an earlier message or the system prompt, the thinking after it fails the check.